**Q: Our team runs Claude Code through Amazon Bedrock. Can we use the Monitor tool, or is it unavailable on cloud providers?**

You can use it, provided you run Claude Code 2.1.310 or later. Anthropic's changelog announced that the Monitor tool and plugin monitors became supported on three clouds: Amazon Bedrock, Google Cloud, and Microsoft Foundry. Monitor is the Claude Code tool that runs a command in the background and passes each line of its output back to Claude, so Claude can follow logs and status as they change. If your installation is older than 2.1.310, update it first, because the support on Bedrock, Google Cloud and Foundry depends on that version or a newer one.